**Q: What does a QuickDesign video command with several reference images look like?**

The QuickDesign skill shows this pattern for Seedance 2.0 R2V (reference-to-video), selected with `--provider seedance`:

```bash
quickdesign video generate \
  --provider seedance \
  --reference-image /path/to/banana-edit.png \
  --reference-image /path/to/product-side.jpg \
  --reference-image /path/to/product-top.jpg \
  --duration 12 \
  --aspect-ratio 9:16 --resolution 1080p \
  --prompt "@Image1 — UGC selfie. The held shoe matches @Image2 / @Image3 exactly. The woman speaks: \"...\"" \
  -o ./seg.mp4 --wait
```

The `--reference-image` flag is repeated once per photo, and the order sets the labels. Here `@Image1` is a nano-banana-2 edit that carries action, pose and setting, while `@Image2` and `@Image3` are raw product photos that anchor the shoe. The example requests a 12-second clip at 9:16 and 1080p, and saves it as `./seg.mp4`.